`claude_meetings`, a value of the `product` field in `GET /v1/organizations/analytics/usage_report`, covers work that Claude Meetings runs for the organization rather than for a user account. The endpoint is the legacy Claude API usage report for Claude Enterprise organizations and needs a `read:analytics` key. Some of that organization-level work is reported under `claude_code` instead, including work from before the organization's reports began to show `claude_meetings`. Other Claude Meetings usage, such as Claude using a member's connectors in a meeting, is reported as the member's own usage.